`type`, `project_number`, `bucket_name` and `region` make up the `provider_config` of a Google Cloud External Storage, Anthropic's record of a bucket for Enterprise Frontier Safeguards (beta) customer-owned storage. Set `type` to `gcp`. Send `project_number` as a string; a project ID is refused. For `region`, give one supported region from the **Connect storage** list in the Claude Console, never a dual-region or multi-region.

```json
{
  "type": "gcp",
  "project_number": "123456789012",
  "bucket_name": "acme-claude-retention",
  "region": "us-east5"
}
```